An automatic turn is a turn that Claude Desktop on third-party (3P) starts in a project chat without a user message. Two events trigger it: a thread (one of the project's tasks) ends, or a reminder that the user set on a thread comes due. The project chat's permission mode governs whether Claude asks before starting another thread in that turn. In **Auto**, the safety classifier decides. From 20.12914.0, **Manual** and **Accept edits** also start threads unasked unless `autoModeEnabled` is `false`. Every thread still asks for approvals according to its own mode.